Made-up values or repeated schema mismatches from Claude Opus 5.6 can come from the request's own schema. With strict tool use or structured outputs, a schema may demand something that the text being processed never supplies, and sending the same request again might give no better result. A prompt that says to answer `null` isn't enough if the schema forbids that value. The schema needs room for missing data, through an optional field or a field that accepts `null`.